# Comparing the markers used in law-student plugin setup

The `cold-start-interview` skill of the law-student plugin (Anthropic's anthropics/claude-for-legal repository) uses bracketed markers to show the status of an answer. Each arises in a different situation.

| Marker | When it appears |
|---|---|
| `[DEFAULT]` | The student chose quick start, and the field lies outside the basics. |
| `[PENDING]` | The student paused, and the field is unanswered. |
| `[PLACEHOLDER]` | The field is unfilled; the marker is distinct from `[PENDING]`. |
| `[premise flagged — verify]` | A legal fact the student stated is in conflict. |

**`[DEFAULT]`.** Quick start asks only who the user is, what they study and the bar jurisdiction if applicable. The skill has Claude tell the student that case-brief format, flashcard style and outlining conventions use sensible defaults, which are usually the thing to tune when output feels off.

**`[PENDING]`.** Saying "pause", "stop" or "let me come back to this" prompts a partial configuration at `~/.claude/plugins/config/claude-for-legal/law-student/CLAUDE.md`, topped by this comment:

```
<!-- SETUP PAUSED AT: [section name] — run /law-student:cold-start-interview to resume -->
```

On the next run Claude is to offer resuming or starting over, without repeating answered questions.

**Placeholders.** Each one should reflect the student's deliberate choice to skip. Before writing the profile, Claude must list all skipped or placeholder questions and ask whether to fill or leave them. Silent gaps are never allowed.

**`[premise flagged — verify]`.** This tag goes in Claude's question to the student. Claude sanity-checks rule citations, statute numbers, case names, deadlines, thresholds, jurisdictions and registration numbers, where it can, before recording them, and asks the student to confirm any conflict, since an error in CLAUDE.md reaches every future output.